**Why would I need tokio just to talk to Claude from Rust?**

Because the example request for Anthropic's Rust SDK runs asynchronously. It sits in an async `main` function marked `#[tokio::main]` that returns `anthropic::Result<()>`, so tokio is installed next to the SDK with two features turned on. Setup is two commands:

```bash
cargo add anthropic
cargo add tokio --features macros,rt-multi-thread
```

The entry point then has this outline:

```rust
#[tokio::main]
async fn main() -> anthropic::Result<()> {
    Ok(())
}
```

The crate is published on crates.io under the name `anthropic`. The Rust SDK is a beta, which is worth weighing when you plan a project around it.